"Edit with Claude" is the button for changing a custom skill's files while you iterate on the skill with Claude in chat. The skill files open beside the conversation, where you highlight the text to change, click "Edit with Claude," and type your request. If the skill has multiple files, you can leave edit requests across them and send them together, and Claude applies them in one pass. Skills require code execution and are available on Free, Pro, Max, Ultra, Team and Enterprise plans.